**Q: I review junior analysts' DCF models. Which mistakes does Anthropic's initiating-coverage skill warn about?**

The skill's valuation reference, in the equity-research plugin of Anthropic's financial-services repository, lists five common discounted cash flow (DCF) pitfalls:

1. **Double-counting growth:** projecting high growth without corresponding investment in capital expenditures (CapEx) and net working capital (NWC).
2. **Unrealistic terminal growth:** the rate should not exceed long-term GDP growth.
3. **Ignoring cyclicality:** earnings should be normalized for cyclical businesses.
4. **Wrong cash flow definition:** the model should use unlevered free cash flow (FCF), not net income.
5. **Inconsistent assumptions:** the discount rate must match the cash flows, so unlevered FCF is discounted at the weighted average cost of capital (WACC).